**One token allowance for a multistep agent run**

Picture a custom agent on the Claude Messages API that researches a topic over many steps. Its developer thinks about tokens in terms of the complete job and wants to state an allowance at that scale. Claude Platform supports an allowance that covers the full agentic loop, with the caveat that it is advisory. The feature is called task budgets, and its parameter is `output_config.task_budget`.